**I pass a model class as `output_format`. Did 1.x break that?**

*Nervous first-timer. My code gives the SDK's helpers `output_format=Model`, and `output_format` appears on a list of things to search for when upgrading the `anthropic` Python SDK.*

Your usage is fine. The `output_format=Model` helper argument, where the value is a model class, is unchanged between 0.x and 1.x. The term is on the search list because a second form shares the name: a raw dictionary.

```text
output_format=Model    model class for the helpers: unchanged, leave it
output_format={...}    raw dict: this is what the upgrade concerns
```

Run `rg -n -F 'output_format'` and look at the value in each match. If every one is a model class passed to a helper, this item needs no edits from you; any raw dict goes on the fix list.